# Briefing note: talking with a colleague who doubts Claude Code

A champion is the engineer who helps teammates start using Claude Code. This note prepares a champion for four doubts, using the responses in Anthropic's Claude Code champion kit.

When the colleague suspects that Claude Code is only autocomplete, a demonstration answers better than an argument. Offer two minutes, live, on a task that calls for reasoning across the repository rather than finishing a single line. Having Claude draft a migration plan, trace a bug across services or explain an unfamiliar file makes the difference visible.

The next doubt is often whether setup is worth the effort. The answer depends on what the colleague already has. Someone with Claude Desktop installs nothing, and only needs to sign in and open the "Code" tab. Someone who prefers the terminal spends roughly two minutes on the install. Running `/init` a single time is sufficient to begin working.

A colleague who is willing to try may still not know what to try it on. Recommend real work with a contained scope. Ask whether they have a bug or a chore that keeps being put off because it is tedious rather than difficult, since that is the ideal first task.

Security and data handling is the one topic that the champion does not answer. The organization's deployment and data-handling policy is already configured, so the question goes to the administrator. Champions should not improvise this answer.